**Faster initial recommendations for payer clinical reviewers**

A payer clinical reviewer may need to reach an initial recommendation on a prior authorization request in significantly less time, without having to write code from scratch. That reviewer is the intended user of Claude's Prior Auth Review sample skill. Because it is a sample, it serves as a starting point to customize, and its initial checks remain subject to verification by a human.